**Do I need to write scripts or export data before Claude can answer questions about Gemini exchange markets?**

According to its listing in the Claude plugin marketplace, no. The Gemini MCP plugin is described as letting you ask a question in natural language and receive grounded answers drawn straight from the APIs of the Gemini digital-asset exchange. The listing names three chores that this removes: copy-pasting, custom scripts and manual data wrangling. In practice you type an ordinary question about prices, order books or your own balances, and the answer is based on data retrieved from Gemini's APIs. This description is the listing's own claim about the plugin.